**Validation as the round picker**

Validation is an optional third slice for large evals, around 150 cases or more, used when hill-climbing a Claude-powered app through rounds of change and re-scoring. It is scored every round and decides which round wins. That frees the test slice to be held back until the end, giving a final number untouched by round selection. The structure adds bookkeeping on top of the default train/test split, and for most evals that extra work is not worth it.